**Code review: a Python reader for Compliance API remote session transcripts**

This script uses the Python `requests` library to print who sent each entry of a remote session.

```python
url = f"https://api.anthropic.com/v1/compliance/apps/sessions/remote/{session_id}/messages"
headers = {
    "anthropic-version": "2026-10-21",
    "Authorization": f"Bearer {compliance_api_key}",
}
body = requests.get(url, headers=headers).json()
for entry in body["data"]:
    if entry["delivery"]:
        print(entry["delivery"]["sender"]["user_id"])
    else:
        print(entry["sent_by_user_id"] or body["session"]["user"]["id"])
save_bookmark(body["next_page"])
```

**Request.** The path and headers are correct. The Compliance API key travels as a Bearer token in `Authorization`, beside `anthropic-version: 2026-10-21`.

**Delivery types.** The null check on `delivery` is needed, but the branch assumes a single shape. The object's `type` is `poll_event`, `session_notice`, `queued_notification` or `unknown`, the last being a delivery method that this API version does not describe yet. The `sender` field belongs to `poll_event`, so switch on `type` first.

**Sender shapes.** Only a `slack_user` sender has `user_id`. A `slack_bot` has `bot_id` and a `subscribed_source` has `name`, while `server` and `unknown` carry just their `type`. The code must also handle a null `sender`, which occurs when the server recorded no single sender: a wake-up, reactions from several people, or some bot posts.

**Fallback attribution.** Remove the `or` clause. `sent_by_user_id` names the human account that sent a turn on an agent-owned session and is often null on user-owned sessions. Null there does not show that the session's `user` sent the turn.

**Pagination.** The script reads one page and saves the token as a bookmark. `next_page` is opaque, and its format may change without notice, so it should not be parsed or kept long-term. Pass it as `page` in a loop, and stop when it is null.